`userPluginMarketplacesEnabled`, when off in a third-party (3P) deployment, affected SSH sessions that stayed running through the update to Claude Desktop v6.28899.2 (2026-11-19). Claude's questions and prompts in those sessions went unanswered. As soon as someone opened or messaged one, Claude Code restarted, and a running tool call and any background shells were lost. Administrators and users needed to let work finish before updating.